A queued session in self-hosted Claude Managed Agents (beta) is waiting for a worker to claim it, and it keeps waiting instead of failing. If it stays queued, no worker is claiming work. Read the environment's queue statistics and look at `workers_polling` (workers that polled in the last 30 seconds) and `depth` (items waiting to be claimed). With the Python SDK:

```python
import os

import anthropic

client = anthropic.Anthropic()

stats = client.beta.environments.work.stats(os.environ["ANTHROPIC_ENVIRONMENT_ID"])
print(f"depth={stats.depth} workers_polling={stats.workers_polling}")
```